The specification `draft-parecki-oauth-client-id-metadata-document-03` defines OAuth Client ID Metadata Documents, which let a client use an HTTPS URL pointing to its JSON metadata as its identifier. When SEP-991 (created 2025-07-07) proposed it for the Model Context Protocol, the specification was still a draft. Bluesky had implemented it, but it had not been ratified or widely adopted elsewhere. SEP-991 warned that the draft might evolve and might contain flaws or implementation challenges that had not yet surfaced. The stated plan for MCP was to follow later drafts and any final standard while keeping disruption to existing implementations low.